Cards on a brainstorming whiteboard map one-to-one to streamed block numbers. Once a long reply pauses and continues, text meant for the second card lands on the first and overwrites it.

Block numbers don't carry across a turn in Resumable Messages, the Claude API beta for resuming paused responses. Each response starts at `index` 0, so a block that paused at `index` 1 can return at `index` 0 in the stream of the resuming request.

The whiteboard should build each response's blocks separately, with a fresh set of buffers per response, and from every delta. That includes deltas marked `"replayed": true`, which repeat output the paused response already returned and are part of the block. The display follows a different rule: it skips a replayed delta if that output was already shown.